Someone who had asked Claude for help drafting a letter to a landlord, complete with names and a street address, later worried that those details might turn up in some company report about usage. The relevant system is Clio, Anthropic's tool for privacy-preserving analysis. When Anthropic uses Clio for research purposes or to analyze how its products are used in aggregate, Clio automatically anonymizes and aggregates the information. It extracts only general patterns and trends, and it omits private or sensitive details, so specifics such as names are not what the output is meant to carry. This handling applies to research and aggregate-usage runs. The safety-focused version of Clio works differently: its results can be linked back to individual accounts, and Anthropic limits viewing to a small number of authorized staff.